**Assembling a signed HTTP call to Claude's US regional endpoint on Bedrock**

With three AWS credential variables exported in a terminal (access key ID, secret access key and session token), a developer can reach Claude's US regional endpoint on Amazon Bedrock (`bedrock-runtime`) directly. The region `us-west-2` appears in both the hostname and the signing string. The model ID `us.anthropic.claude-opus-5-6` belongs in the path, ahead of `/invoke`. The API version travels in the body as `"anthropic_version": "bedrock-2023-05-31"`. cURL does the signing through its `--aws-sigv4` option:

```bash
curl https://bedrock-runtime.us-west-2.amazonaws.com/model/us.anthropic.claude-opus-5-6/invoke \
  --aws-sigv4 "aws:amz:us-west-2:bedrock" \
  -u "$AWS_ACCESS_KEY_ID:$AWS_SECRET_ACCESS_KEY" \
  -H "x-amz-security-token: $AWS_SESSION_TOKEN" \
  -H "content-type: application/json" \
  -d '{
    "anthropic_version": "bedrock-2023-05-31",
    "max_tokens": 1024,
    "messages": [{"role": "user", "content": "Name three primary colors."}]
  }'
```